**Returning Claude Code's auto mode to its default configuration**

Auto mode customizations kept in the `autoMode` section of your user settings file can be cleared in one step on Claude Code v2.1.212 or later. The command that deletes that section and brings back the defaults is `claude auto-mode reset`. You are asked to confirm before the file is written, unless `-y` or its long form `--yes` is included:

```bash
claude auto-mode reset --yes
```

Any rules supplied through managed settings or the `--settings` flag remain in force.